**How do `cert_dir` and `ANTHROPIC_IDENTITY_TOKEN_FILE` relate? I figured `cert_dir` was only for certificates.**

Despite the name, `cert_dir` is also where spiffe-helper writes the JWT-SVID, the signed SPIFFE token used for Workload Identity Federation with the Claude API. spiffe-helper fetches that token from the SPIRE Agent and saves it as `jwt_svid_file_name` under that directory:

```text
agent_address = "/run/spire/sockets/agent.sock"
cert_dir      = "/var/run/secrets/anthropic.com"

jwt_svids = [{
    jwt_audience       = "https://api.anthropic.com"
    jwt_svid_file_name = "token"
}]
```

Join the directory and the file name from this `helper.conf`, and you have the path your application needs:

```text
ANTHROPIC_IDENTITY_TOKEN_FILE=/var/run/secrets/anthropic.com/token
```

The audience is always `https://api.anthropic.com`.